**What version 2.17.0 changes about profiles in the `ant` CLI**

Two profile behaviors in the `ant` CLI for the Claude API depend on whether the installed version is older than 2.17.0. A profile is a named store of settings and tokens, selected with the `--profile` flag or the `ANTHROPIC_PROFILE` environment variable.

| Situation | Before 2.17.0 | From 2.17.0 |
|---|---|---|
| `ANTHROPIC_API_KEY` or `ANTHROPIC_AUTH_TOKEN` is exported | It overrides every profile. | It overrides every profile except one passed with `--profile`. |
| `ANTHROPIC_PROFILE` names a profile that doesn't exist | The profile is skipped with no note. | It is an error, unless `ANTHROPIC_API_KEY` or `ANTHROPIC_AUTH_TOKEN` is set. |

The first row describes the most frequent authentication problem with `ant`: a forgotten export that wins over the login you meant to use. The CLI mentions it on stderr, and `ant auth status` names the winning source.

The second row is harder to notice on older versions. After skipping the missing profile, an `ant` release before 2.17.0 does not fall back to the active profile. If the environment holds no key, no token, no federation settings and no platform settings, the request is sent without any credential.

```sh
# "prdo" is a typo for "prod"; no key or token is exported
ANTHROPIC_PROFILE=prdo ant models list
```

On 2.17.0 or later this command stops with an error. On an earlier version with nothing else configured, it goes out unauthenticated.

The Anthropic SDKs read the same variable. Current SDKs treat a nonexistent profile in `ANTHROPIC_PROFILE` as an error and do not fall through to other credentials. The TypeScript SDK before 1.0 and the PHP SDK before 1.0 behave differently, because they skip the missing profile.